Beatriz is Primary Owner of a HIPAA-enabled Claude organization. Her scientists want research tools, her engineers depend on Claude Code Review, and she plans to try the change and roll it back if anyone complains.

That plan won't work. Setting up Claude Science (beta) in a HIPAA organization requires the unified HIPAA configuration, and applying it can't be undone. The organization loses Claude Tag, Claude Code Review, Claude Security and some other features. It also ends zero data retention for Claude Code, if the organization has it; such an organization must first contact its Anthropic account team to request the configuration.

If Beatriz proceeds, members back up their Cowork and Claude Code work, and then she, as Primary Owner, applies the configuration. Claude Science still isn't covered under the Business Associate Agreement, so protected health information must stay out of it.